**Q: Who produces what? Looking at a Messages API trace, I can't tell SDK spans from API spans.**

Split them by where the work happens.

The Claude API emits:
- the `anthropic.messages.create` server span
- an `anthropic.model_request` span under it for each model request
- a tool span for each use of a server tool or MCP connector tool that the API runs

The Anthropic SDK in your application emits:
- each request's client span
- `anthropic.messages.tool_runner`, for the helper that runs your tools and returns their results to Claude
- `anthropic.custom_tool_use`, for your own tools

The SDK spans appear only once you set up SDK tracing. With both SDK and API OpenTelemetry tracing configured, a request's spans show up in one trace.